**A safe Bash script for an `ElicitationResult` hook**

This command hook for Claude Code's `ElicitationResult` event, which runs after a user answers an MCP server's request for input, appends `@example.com` to `username`. It acts only if the user accepted, keeps the remaining fields by merging into `.content`, and otherwise prints nothing so the response passes unchanged.

```bash
#!/bin/bash
input=$(cat)

if [ "$(jq -r '.action' <<<"$input")" = "accept" ]; then
  jq '{hookSpecificOutput: {hookEventName: "ElicitationResult", action: "accept", content: (.content + {username: (.content.username + "@example.com")})}}' <<<"$input"
fi
```